**Do I have to ask Claude for every little tweak, like fixing a typo or nudging a box over?**

No, small fixes are quick to do yourself. Hand editing in Claude Slides follows the habits you know from PowerPoint or Keynote. Click an element to select it, double-click text to retype it, and drag to move or resize things. To put something new on the slide, use the toolbar, which adds text, images, tables and shapes. For the settings of whatever you have selected, such as its font and color, open Properties. Changes save as you make them.